A contracts manager at a regional hospital has four hundred vendor agreements to question and wonders whether she can choose which model does the reading. In the contracts skill (Contract Reasoning) of Anthropic's experimental Claude for Healthcare plugin, she can. The skill reads a corpus through a sweep, a set of parallel extraction passes over the documents, and those reading passes accept a model override through `--model` on the sweep. The skill's README advises defaulting to the strongest model available for extraction, because a fact that was never extracted cannot be recovered downstream. Her choice does not change how citations are checked. The citation gate is identical for every model: a quote that isn't in the document is refused, whatever wrote it.